Elena manages a mixed fleet. Some people use Code sessions in Claude Desktop on their laptops, some connect over SSH, and some work in WSL. She wants one place to switch off telemetry, error reports, and web fetching for all of them.

The `env` block of the JSON on the Enterprise Admin Console's **Claude Code** page reaches all three. In Claude Desktop 20.24353.0 or later, Code sessions follow five variables from it: `DISABLE_TELEMETRY`, `DO_NOT_TRACK`, `DISABLE_ERROR_REPORTING`, `CLAUDE_CODE_DISABLE_NONESSENTIAL_TRAFFIC`, and `CLAUDE_CODE_DISABLE_WEB_FETCH`. For example:

```json
{
  "env": {"DISABLE_TELEMETRY": "1"}
}
```

These five also apply in SSH and WSL sessions, unless a launcher on the host drops them, so Elena checks her remote hosts for one. They apply as well on computers whose Claude Code managed settings don't set `"parentSettingsBehavior": "merge"`, where Code sessions ignore most of the other JSON.